Contact confidence is a required label on every contact row in a prospect list from the lead-finder skill, part of Anthropic's Small Business plugin. It takes one of three values. "Verified" means the address or number came from a source that confirms it. "Inferred" means it was constructed from a pattern, such as a standard email format. "Unknown" means no route was found.